IP allowlist changes made through the Claude Admin API (beta) can take up to 15 minutes to reach an organization's traffic, and that applies to removals as well as additions. In Claude Enterprise, some connections take longer. Once a change is sent, watch applications for 403 responses and add any address that the new list missed.